**Q: How does the competitive-analysis skill in Anthropic's financial-services repository judge whether a competitor has a real moat?**

Step 9, synthesis, of the skill in anthropics/financial-services includes a moat assessment in which Claude rates each competitor Strong, Moderate or Weak on four moats.

Network effects are assessed by the strength of the user/supplier flywheel and by whether they are cross-side or same-side. Switching costs are assessed by technical integration depth, contractual lock-in and behavioral habits. Scale economies cover unit cost advantages at volume and minimum efficient scale. Intangible assets include brand, proprietary data, regulatory licenses and patents.